A crossword publisher's developer keeps listing a directory on her server every few seconds to guess how far a puzzle-generating agent has come. Files show results only after they're written, and she wants to watch the work as it happens.

Her agent runs on Claude Managed Agents (beta) with a self-hosted environment. In that arrangement Claude runs on Anthropic's side and requests tool calls, and a worker on her server executes each call and posts the result back. Tool inputs and outputs still flow to Managed Agents, even though execution is local.

The session event stream is the feature for following an agent's work in real time, and it applies to a session on a self-hosted environment. Reading a file on the server remains useful for confirming where a tool ran; for live progress, she should follow the session's event stream.